**Q: What does a cut-off advisor result look like in JSON when the advice is redacted, and what do I do with it?**

With the Claude API's advisor tool (beta) and `max_tokens` set on the tool definition, the block looks like this:

```json
{
  "type": "advisor_tool_result",
  "tool_use_id": "srvtoolu_abc123",
  "content": {
    "type": "advisor_redacted_result",
    "encrypted_content": "EqQBCkYIBRgCIiQ3YTAwMjY1Mi1mZjM5LTQ1NGUtODgxNC1kNjNjNTk1ZWI3Y...",
    "stop_reason": "max_tokens"
  }
}
```

The advice is encrypted, but `stop_reason` is readable, and it's present whichever advisor model you use. When it says `"max_tokens"`, choose between raising the cap and letting the executor (the model doing the task) proceed with partial guidance. To judge how tight the cap is, compare it with `output_tokens` on each call's `advisor_message` entry in `usage.iterations`.